**Q: Our status page turns green whenever a scheduled run on self-hosted Claude Managed Agents reports success. Good enough?**

Green there tells you only that a session started. A run of a scheduled deployment counts as a success the moment its session starts, even if a model call fails afterward, so your page can show success for work that was never completed. To confirm that the agent finished, read the session history.

Runs that never start are a separate problem with a separate check. When a scheduled deployment stops starting sessions, use the server API key to list the runs that have errors, then use each error to fix the deployment.